Important findings get buried when a reviewer catalogues every way an eval falls short of the ideal. Someone choosing between two prompts for a Claude application needs the few issues that bear on that choice, and a long, preachy list hides them. The test for inclusion is therefore relevance to the decision at hand. Applying it keeps an eval audit report, the reviewer's write-up for the eval's owner, down to a handful of items that matter.